**Q: My plugin's skill relies on an MCP server from my personal Claude Code config. It works in normal sessions but not under `claude plugin eval`. Can a scaffold script set the server up?**

No, a `scaffold_script` can supply only files and git state. The server is missing because personal Claude Code configuration doesn't load in an eval run. Absent from the run are your user settings file, hooks, `CLAUDE.md` files, MCP servers, other installed plugins, memory, and skills. The fix is to move the dependency into the plugin you're testing: any skill, agent, hook, or MCP server that a case depends on has to ship in the plugin under test. The same applies if a case leans on a personal skill or another installed plugin.